`web_search` is the name under which a Claude API request enables web search, a server tool, meaning a tool that Anthropic runs. With it, Claude searches the web and cites the results it finds. The basic version is declared in the request's `tools` list like this:

```json
{
  "type": "web_search_20250305",
  "name": "web_search",
  "max_uses": 10
}
```

The API executes each search itself. The call shows up in the response as a `server_tool_use` block, its outcome arrives in a `web_search_tool_result` block, and the application sends no `tool_result` for it.